**One Claude model for every feature in our product, or pick per use case? Latency is the complaint we hear most.**

Match the model to the use case. Anthropic offers a range of Claude models whose capabilities and performance characteristics differ, and choosing the appropriate one is among the most direct ways to bring latency down. Latency here means the time the model takes to process a prompt and generate output.

For each feature, write down what it needs in two respects, speed and output quality, and select the model that best fits both. Where speed is critical, Claude Haiku 5.5 (`claude-haiku-5-5`) gives the fastest response times while keeping high intelligence. A feature with different quality requirements deserves its own evaluation.